Syracuse University's educational series is, according to Jeff Rubin, the means by which the university shows faculty how to change assessment in the age of AI. Rubin, the university's Senior Vice President and Chief Digital Officer, brought it up in Anthropic's customer Q&A when asked about AI being used for cheating. He said he had made such changes in his own classes, and his verdict on the approach was "It works."